Competitor Shop Tracker for Etsy, a plugin in the Claude marketplace, includes six skills, each meant for a particular kind of request from an Etsy seller. Their names are compare-etsy-shops, compare-prices, find-tag-gaps, follow-competitor-shops, study-one-listing and top-shops-in-category. The plugin's listing describes what each one does and when it should be used.